Firetiger is a plugin for Claude Code, listed in the Claude plugin marketplace, that covers Firetiger observability workflows and MCP-powered investigations. Its listing describes it as bringing autonomous observability workflows directly into Claude Code. Once the plugin connects to Firetiger's MCP-powered platform, a developer can monitor applications, investigate production issues and query telemetry data. All three activities happen inside the editor, so the developer has no need to leave it for another tool.